A build engineer at a game studio has two identifiers in his notes, `plugin_01JyHfbRkZvD1gW7oTqXc3Ne` and `pluginver_01KaZmQpRsTuVwXyZ2b4c6d8`, and cannot remember which goes where in the URL. In the Get Plugin Version endpoint of the Claude Plugins API, which is available to Claude Enterprise organizations only, the prefixes settle it. The `plugin_id` path parameter takes the ID of the Plugin, prefixed `plugin_`. The `version` path parameter takes the ID of a Plugin Version, prefixed `pluginver_`:

```
GET /v1/organizations/plugins/plugin_01JyHfbRkZvD1gW7oTqXc3Ne/versions/pluginver_01KaZmQpRsTuVwXyZ2b4c6d8
```

When he only cares about the newest version, he needs no version ID at all. The literal word `latest` goes in its place:

```
GET /v1/organizations/plugins/plugin_01JyHfbRkZvD1gW7oTqXc3Ne/versions/latest
```